A `[1m]` entry in the Claude apps gateway's `models` list offers Claude Desktop's 1M context option by hand. Use it when the gateway server runs Claude Code older than v2.1.284 or an entry names no Claude model. List the plain ID and the ID with `[1m]` appended, sharing one `upstream_model` map, and Claude Desktop shows them as one model with a 1M option. The gateway serves the entry unchecked, so add it only for models your upstreams serve at 1M.

```yaml
models:
  - id: corp-sonnet
    upstream_model:
      bedrock: arn:aws:bedrock:us-east-2:123456789012:application-inference-profile/sonnet-5-prod
  - id: corp-sonnet[1m]
    upstream_model:
      bedrock: arn:aws:bedrock:us-east-2:123456789012:application-inference-profile/sonnet-5-prod
```